A data-analysis agent on Claude Sonnet 5.5 reasons about odd spreadsheet rows in its thinking but never mentions them in replies. After its developer added a tailored summarization prompt, those observations vanished whenever history was condensed.

The cause is how custom `instructions` work in threshold compaction, the beta `compact_20260112` edit of the Claude Messages API (header `compact-2026-01-12`) that summarizes context at a token threshold. With a custom prompt, certain models summarize from the visible conversation only, so anything recorded solely in earlier thinking blocks is left out. The affected models are Claude Fable 5.2 and 5.1, Claude Mythos 5.2 and 5.1, Claude Opus 5.6 and 5.5, Claude Sonnet 5.6 and 5.5, and Claude Haiku 5.5.

Because this agent's summary needs those details, the fix is to remove `instructions` and keep the default prompt.